Opus Growth, a Claude marketplace plugin for managing advertising through chat, also reports on a user's visibility. Its listing says that it shows where the user stands on Google and in AI answers, and it names three things: the user's Google rank, keyword search volume, and whether ChatGPT cites the user.